**`402 linked_organization_billing_unavailable`: meaning by timing**

`linked_organization_billing_unavailable` is a Claude API error in Claude Platform linked billing (beta) whose meaning depends on when it arrives. Before a reply starts, Anthropic can't bill the customer's organization, for example because it's suspended. After Claude has started a reply, the credit usually ran out, though a suspension can also cut a reply. A request that isn't streamed gets HTTP `402` both times, so ask the customer to check their account and billing status and to buy credits. No credit at the moment the request arrives gives `linked_organization_spend_limit_reached` instead.